# Design note: retention behavior of S3 and Google Cloud Storage buckets for EFS

Enterprise Frontier Safeguards (EFS, in beta) can store Sealed Safety Data in a customer-owned Amazon S3 or Google Cloud Storage bucket. The two remove data differently, which affects how each is operated.

**Google Cloud Storage.** Removal is by age. Lifecycle rules on the bucket delete every object of Sealed Safety Data after it is 28 days old. Don't change those rules.

**Amazon S3.** Several IAM roles take part. On Claude Platform, Anthropic uses the maintenance role to delete objects under `slab/` and `media/`, and it waits to delete a `slab/` object until all of its contents are past the retention period. A bucket that uses `safeguards-data/` follows the same deletion and version-protection rules for the matching prefixes inside it.

Version protection varies by prefix. The `NobodyHardDeletesSlabVersions` policy statement guards `slab/`, and no similar statement covers the rest. Versions under `media/` can be permanently deleted by the media-erasure role. Transcripts, Safety Cases, summaries and Safety Notices can be permanently deleted by the transcripts and review roles, while your team's responses can't be.

Plan for some S3 objects to persist, as the setup files contain no lifecycle rule for them. Anthropic's software never deletes under `slab-manifest/`, so that prefix grows. A `slab/` object survives if Anthropic didn't delete it within the limited number of days that it looks through that day's objects. Interrupted or repeated writes can leave untracked, encrypted objects under `media/`, and the monthly cleanup doesn't always remove them.

An extra expiry rule is not a fix for this growth. Adding a rule that expires or archives objects, or enabling S3 Object Lock, fails **Test setup** and Anthropic's daily check. Lifecycle changes go through `ReviewExpiryDays` alone.